Wen is writing unit tests for a cleanup service at a publishing company. The service removes completed bulk jobs from the Claude API, and Wen wants a realistic mock of the reply so the tests can confirm that a removal succeeded.

The service calls Delete a Message Batch, `DELETE /v1/messages/batches/{message_batch_id}`. In the beta API reference this endpoint returns a `BetaDeletedMessageBatch` object. An example 200 response looks like this:

```json
{
  "id": "msgbatch_013Zva2CMHLNnXjNJJKqJ2EF",
  "message_batch_id": "msgbatch_013Zva2CMHLNnXjNJJKqJ2EF",
  "type": "message_batch_deleted"
}
```

Wen uses this as the fixture. In the example, `type` is `message_batch_deleted`, and both `id` and `message_batch_id` hold the batch's ID. Only a Message Batch that has finished processing can be deleted, so the tests should also check that the service cancels an in-progress batch first.